**Q: Any way to script Zoom BYOS storage locations instead of using the portal?**

Use the Zoom Video SDK BYOS Storage APIs. BYOS (Bring Your Own Storage) is the Video SDK feature that saves cloud recordings directly to your Amazon S3 bucket, and four endpoints manage its storage locations:

```
GET    /v2/videosdk/byos/storage
POST   /v2/videosdk/byos/storage
PATCH  /v2/videosdk/byos/storage/{storageId}
DELETE /v2/videosdk/byos/storage/{storageId}
```

The `GET` call lists storage locations and the `POST` call adds one. To change an existing location, `PATCH` updates it and `DELETE` deletes it; both take the location's `{storageId}` in the path.